The Messages API accepted up to 20 images per request, according to the evaluation log of the Claude Cookbook guide "Retrieval augmented generation", published July 2, 2024. The claude.ai interface had a lower limit, up to 5 images per turn. Both numbers reflect the Claude documentation of that time, which the guide used as its knowledge base. The two limits were counted in different units: the API limit applied to each request, and the claude.ai limit applied to each turn.